**Consulting an equal or stronger model during a turn**

The primary thread of a Claude Managed Agents session can seek strategic guidance from another model while a turn is under way, an ability added on August 7, 2026. A model weaker than the agent's own does not qualify; it must be equally capable or more so. To set this up, add a `{"type": "advisor"}` entry to the agent's multiagent roster and name the model in `model`. The consulted model is called the advisor.